The organization's Owner raised a spend limit this morning, and a QA engineer keeps refreshing a pull request that Claude passed over yesterday for lack of budget. He wants to know how to get that missed review.

In Code Review, the Claude Code feature that reviews pull requests, a review skipped for budget is obtained by asking for it after the budget is restored. The pull request to act on carries Claude's comment beginning with "⚠️ Code review skipped". He posts:

```
@claude review
```

The conditions for comment commands apply. The command goes at the start of a new top-level comment, and the commenter needs write access, meaning write, maintain, or admin permission on the repository. If the engineer lacks it, a teammate who has it should comment instead.